When Amazon Bedrock traffic from Claude Desktop on 3P (third-party inference) should go through a gateway proxy or a VPC endpoint, the administrator gives the app that address. It is written as `https://` followed by the host name and whatever path is required, as in `https://bedrock-proxy.example.corp`. For Amazon's Bedrock Mantle hosts, the required path is `/anthropic`. The string key that takes this address, supported since version 1.2581.0, is `inferenceBedrockBaseUrl`.